**Installing a desktop extension**

Desktop extensions, which connect Claude to tools running on the user's computer, are installed from the Claude Desktop app. The path is Claude Desktop → Settings → Desktop app → "Manage" next to Extensions. In the older Settings layout, the path is Settings → Extensions. An installed desktop extension runs locally and is available in Claude Desktop and Claude Code, not on web or mobile.